An animation studio's pipeline developer gives Claude a rendering tool through the Messages API. Renders take a long time, and he needs something the model can call while a render is still going.

`WaitTool20261101` is the tool that the model calls when it has nothing to do until a running tool call has a result. Anthropic's reference says to declare it from the first request of a conversation, so that `tools` does not change midway. A request must declare it once `messages` holds a `tool_result` whose `status` is `running`, or a later result for the same call.

The API itself does not wait. After a `wait` call, he sends the next request when a result is ready, or when any `timeout_seconds` in the call's input or his `max_wait_seconds` has passed. That request answers the `wait` call with its own `tool_result`.